`downloads.claude.ai` is the Anthropic host that Claude Desktop uses for three things: the virtual machine image that Cowork runs shell commands in, the Claude Code binary, and app updates. Claude Desktop reaches it over HTTPS on port 443. It is one of three hosts, with `claude.ai` and `api.anthropic.com`, that the Cowork (local mode) setup for the Claude Enterprise HIPAA configuration depends on.